**Q: If the Claude Code Migration Kit's feasibility report can't work something out read-only, it's supposed to hand me a prompt rather than guess. Do I have that right?**

Yes. The feasibility prompt (`prompts/00-feasibility.md`) in Anthropic's Claude Code Migration Kit says that where a step needs analysis that can't be done read-only, "the filled-in prompt is the answer, not a guess."

This belongs to the part where Claude instantiates the six migration steps for your repository. It explains what each step concretely means there and which kit prompt runs it, with the blanks filled in using your paths and units of work. Cost follows a similar rule: it appears as a visible multiplication, units of work × per-unit estimate, or as the word "unknown."